# Pre-merge checklist for changes to `ant apply` resource files

Work through this list before merging a change to a repository whose agents, environments, skills, memory stores, deployments or vaults are synced to the Claude API with `ant apply` (`ant` CLI 1.30.0 or later; vault files need 1.34.0 or later).

**1. Does the diff delete a resource file?**
Deleting the file does not remove the resource. `ant apply` prints a warning and leaves it on the API. If the resource should go, schedule a run with `--prune`. Pruning archives resources, with one exception: a skill is deleted.

**2. Does the diff rename a resource file?**
A rename such as `environments/cloud.yaml` to `environments/review.yaml` is not carried over to the API as a rename. The new name declares a new resource, and the original stays until a `--prune` run removes it. Confirm that the author wants a new resource.

**3. Does the diff remove a field?**
The field is cleared on the resource only when the API allows that field to be cleared. Otherwise it keeps its current value, as does any field that the file never set. To see what will happen, print the detailed plan, which changes nothing:

```bash
ant apply --dry-run .
```

**4. Does the diff add a README or CI configuration?**
Files like these, which match none of the rules that `ant apply` uses to identify a resource kind, are skipped when the command walks a directory.

**5. Does the diff change which files are named on the command line?**
Naming a file overrides that skipping. An unmatched Markdown file that is named explicitly is applied as an agent, so `ant apply README.md` would treat the README as one. An unmatched YAML or JSON file that is named explicitly causes an error.